Up to 5,000 characters can be passed in a Claude Code deep link query as of version 2.1.85, and a long pre-filled prompt brings up a "scroll to review" warning. The release before it, 2.1.84, changed where the link lands: the user's preferred terminal is opened rather than the first one in the detection list. These links use the `claude-cli://` scheme, with queries written as `claude-cli://open?q=…`.